The `config` argument of `client.beta.environments.create` in the Python SDK defines the type and network access of a Claude Managed Agents (beta) environment. This call builds a cloud environment with a single allowed host:

```python
environment = client.beta.environments.create(
    name="support-agent",
    config={
        "type": "cloud",
        "networking": {
            "type": "limited",
            "allowed_hosts": ["help.example.com"],
        },
    },
)
```

It serves a support agent that reads a help center with `web_fetch`, which is why `help.example.com` appears. The agent also looks up orders, but your application runs that lookup, so no entry is added for it.